**Self-Test: Name the Plugin**

Each description matches one plugin in Anthropic's repository anthropics/knowledge-work-plugins. Connectors are a plugin's links from Claude to external tools.

**Questions**

1. Which plugin connects to PubMed and Benchling?
2. Which plugin enforces brand voice?
3. Which plugin turns resolved issues into knowledge base articles?
4. Which plugin keeps personal context so that you repeat yourself less?

**Answers**

1. The bio-research plugin. It links Claude to preclinical research tools and databases for literature search, genomics analysis and target prioritization, with the aim of accelerating early-stage life sciences R&D. Its other connectors are BioRender, bioRxiv, ClinicalTrials.gov, ChEMBL, Synapse, Wiley, Owkin and Open Targets.
2. The marketing plugin. Content drafting, campaign planning, competitor briefs and performance reporting across channels also belong to it. It connects to Slack, Canva, Figma, HubSpot, Amplitude, Notion, Ahrefs, SimilarWeb and Klaviyo.
3. The customer-support plugin. Its remaining tasks are ticket triage, drafting responses, packaging escalations and researching customer context. Slack, Intercom, HubSpot, Guru, Jira, Notion and Microsoft 365 make up its connectors.
4. The productivity plugin. Alongside personal context it manages tasks, calendars and daily workflows. Its eight connectors are Slack, Notion, Asana, Linear, Jira, Monday, ClickUp and Microsoft 365.